**Questions and answers: offering Enterprise Frontier Safeguards to your own customers**

These answers are for companies on Claude Platform on AWS that build products on Claude and are considering Enterprise Frontier Safeguards (EFS), currently in beta.

*We have EFS access. May we offer it to our customers?*
Only with Anthropic's approval of your company for that use. Without it, EFS is restricted to your organization's internal use. Basic eligibility is also required, so an organization that Anthropic hasn't approved for EFS starts by applying.

*What is Access Transparency, and can we disable it later?*
It records access by Anthropic personnel to the data that it covers. There is no way to turn it off after it has come on, so treat any action that enables it as permanent.

*Does serving customers change how Access Transparency works?*
Yes, a different set of rules applies when you offer EFS to customers. The scope is narrow: the organization that carries your customers' traffic is the only one subject to them.

*How do we find out where Access Transparency is already on?*
Your Anthropic account team can tell you which of your organizations and workspaces have it.

*We belong to other Anthropic access programs. Is that a problem?*
It can be, because some programs can't coexist with EFS. Give your account team or Anthropic support the list of programs that your organizations use. The Cyber Verification Program can be combined with EFS.